**We replaced an old cross-organization key with a Compliance Access Key created in claude.ai after June 2026. Deleting projects in sibling organizations stopped working. Why would a newer key do less?**

For projects in the new projects experience, the reach of a Compliance API delete depends on the key. A Compliance Access Key created in claude.ai after June 2026 deletes them only in the organization it was created in. Keys created at admin.claude.com, along with most older keys that work across all organizations, can delete them in any organization under your parent organization, which matches how your old key behaved. An organization's compliance settings can still refuse a delete with a 403 whose error code is `organization_requires_own_api_key` or `organization_compliance_restricted`.